# Retrospective: What a Travel-Planning Assistant Was Rewriting Between Turns

A team running a trip-planning assistant on Claude Fable 5.1 audited it for preserved thinking, the Claude API check that ties each replayed `thinking` block to the unchanged `system`, `tools` and messages that preceded it.

**First pass.** The team diffed consecutive captured requests. They treated the output as candidates, because such a diff is fallible both ways: it flags changes that the API tolerates, and it is blind to things like the bytes of a hotel photo behind a URL or any part of the request that the capture omitted. Ground truth is the API's response and nothing else.

**Watching live traffic.** To get that response without risk, they added only the beta header `anthropic-beta: thinking-binding-controls-2026-08-01` to production requests and left `thinking.block_binding` unset. The model's input did not change, and on requests that got no error the API listed the blocks that failed the check. Measuring the cost of enforcement needs the `block_binding` field, so that work went to a test slice.

**Recording the findings.** Each edit was logged with four items: the API's `pattern` naming the cause, the place in the code, the traffic class affected, and a deliberate-or-accidental label.

**Fixes.**

- A timestamp in the system prompt served no purpose. It was accidental, so it was deleted.
- A plugin that landed inline on request 2 was also accidental, and that edit was removed outright.
- Compaction of long itinerary discussions was deliberate, since the product depends on it. The team replaced it with its append-only form, meaning a form that changes nothing already sent.

Had a deliberate edit lacked an append-only form, the team would have measured it first and then decided what to do with it.